To replace the tunnel token of a Claude Platform MCP tunnel (research preview) deployed by Helm with programmatic access, raise a version number in `values.yaml` and upgrade the release. Rotation takes effect on that upgrade. The key to change is `tunnel.tokenVersion`; if it currently holds `"1"`, the edited file reads:

```yaml
tunnel:
  tokenVersion: "2"
```